Running Claude Code with no human involvement at all calls for an isolated environment first. A container, VM, or the sandbox runtime is required, and on Linux and macOS the process should run under a non-root user. Inside that environment, the command is `claude -p "<prompt>" --dangerously-skip-permissions`. Not every call goes through: the small set that would otherwise raise a prompt gets denied in such a `-p` run. Configuring this mode in a settings file does nothing for cloud sessions, which ignore it.